Suppose auto-compact is turned off in Claude Code and every message now fails with `Context limit reached`, or with `Prompt is too long` in `-p` output. The conversation has passed the model's context window, which `/context` flags with a `Context exceeds` warning, and the failures continue until you act. Check which commands the warning lists. If it offers `/compact`, you can run that; to start over instead, the command is `/clear`.